An older cluster that once served a ski resort's lift-ticket website is sitting idle, and the resort's developer would like to reuse it for an agent that compiles snow reports. She needs to know whether it qualifies.

Self-hosted Claude Managed Agents sets four conditions for a Kubernetes cluster. On Google Kubernetes Engine (GKE), three of them map to specific GKE features:

- **Version:** Kubernetes 1.30 or later.
- **The Agent Sandbox controller:** on GKE, the Agent Sandbox add-on provides it.
- **Nodes that run gVisor:** on GKE, this means a GKE Sandbox node pool.
- **A network plugin that enforces NetworkPolicy:** on GKE, either Dataplane V2 or Calico.

If her cluster is on 1.29, or its network plugin doesn't enforce NetworkPolicy, it doesn't meet the prerequisites yet. Clusters outside GKE follow the same install steps, but their cluster prerequisites and a few chart values differ.